The Claude Console's **Unlink** action ends a sign-in connection, the lasting link between an OAuth app and a user's Claude account in the Sign in with Claude beta, by connection ID:

1. Open the app's **User events** tab, locate the user's `sub`, and copy their most recent **Connection ID**.
2. Switch to **Overview** and find the row that has that ID.
3. Choose **Unlink** in the row's menu, then confirm.

The unlink can't be undone. When the ID is nowhere to be found, the user can unlink on claude.ai.